Claude Code's usage-limit wait, which holds an interactive session open until a claude.ai usage limit resets and then continues the task (v2.1.234 or later), ends when you send a prompt. Claude Code sends that prompt instead of waiting. Should the prompt hit the limit too, it stays in the conversation and the wait starts again. Exiting Claude Code also ends the wait without continuing the task, and resuming the session later doesn't restart it.